**I assumed `availableModels` only controls the main chat model in Claude Code. Do subagents and the advisor get to use whatever they want?**

They don't. The administrator's allowlist reaches well past the main session. For subagents and teammates, it applies to:

* The `model` field in subagent frontmatter
* The Agent tool's `model` parameter
* Agent team teammate models
* `CLAUDE_CODE_SUBAGENT_MODEL`
* The model picker in the `/agents` wizard, on v2.1.197 and earlier

The advisor model is checked as well, whether it comes from the `advisorModel` setting or the `--advisor` flag. Background agents are also covered: the model selected in the dispatch picker is subject to the same list.